**Getting a `vlt_` ID for Claude Managed Agents in Java**

An ID that begins with `vlt_`, such as `vlt_01ABC...`, identifies a Claude Managed Agents vault, which stores MCP server credentials. A Java program needs this ID to add credentials to the vault and to attach it to a session. To obtain one with the Anthropic Java SDK, build `com.anthropic.models.beta.vaults.VaultCreateParams` with a display name, send it through the beta vaults `create` method, and read `id()` from the result.

```java
var params = VaultCreateParams.builder().displayName("Alice").build();
var vault = client.beta().vaults().create(params);
var vaultId = vault.id();
```